**To be safe, could I overlap a little and include the previous user question again on each continue call of a Claude message thread?**

Overlap makes things worse. With message threads (beta) on the Claude API, the server rebuilds the conversation from what it stored plus the messages you send, and it never checks the new ones against the old ones. A repeated message can end up in the conversation twice, or the request can return an error. One case that returns an error is a continue request that opens with the previous response.

Track which messages came after the response whose `id` you pass as `previous_message_id`, and send exactly those. Usually that is one `user` message holding the next turn or `tool_result` blocks.